**Why Claude Desktop shows an import prompt, and how to stop it**

Users of Claude Desktop can see a prompt to import when three conditions meet: import is turned on, Claude finds earlier sessions on the device, and the administrator has left the banner setting without a value. This behavior began on 2026-12-08 with v18.57950.1. Administrators who prefer that the prompt not appear assign the value `off` to the managed configuration setting `claudeAiImport.bannerBehavior`.